**Our team assumed prompt injection is basically the only agent threat Anthropic's Zero Trust guide worries about. Is that the case?**

No, prompt injection is one item among several. Anthropic's "Zero Trust for AI agents" guide, published May 27, 2026, describes the current threat landscape for AI agents as including prompt injection, tool poisoning, identity and privilege abuse, memory poisoning, and supply chain attacks. Some of these line up with the adaptations Anthropic proposes for Zero Trust in agentic systems, which include cryptographically rooted identities, permissions scoped per task, and memory protected against poisoning.